**Two Foundry deployments, one request, different results**

The same Claude request can succeed on one Microsoft Foundry deployment and come back with a 400 on another. When the request involves the Files API, programmatic tool calling, code execution or Agent Skills in the Messages API, the hosting option explains the gap. These work only where the deployment is Hosted on Anthropic, and the failing deployment is Hosted on Azure. That Azure-hosted option can still search and fetch the web, but only through the basic `web_search_20250305` and `web_fetch_20250910` tools.